The Zoom Team Chat API and the Zoom Chatbot API overlap on three message features, according to the feature comparison in the Zoom Plugin's API Selection Guide. Each supports plain text messages, and each supports markdown. Both also support images, though at different levels: image support is basic in the Team Chat API, which posts as a user, and rich in the Chatbot API, which posts as a bot.